An exception thrown while inspecting a raw `JsonValue` by type in the Anthropic Java SDK can mean that the visitor had no method for that type. This visitor covers null and nothing else:

```java
String result = value.accept(new JsonValue.Visitor<>() {
    @Override
    public String visitNull() {
        return "It's null!";
    }
});
```

An array, object, string, number, boolean or missing value falls through to a fallback that throws by default. There are two fixes. One is to implement the matching method: `visitArray`, `visitObject`, `visitString`, `visitNumber`, `visitBoolean` or `visitMissing`. The other is to override the fallback itself, which is `visitDefault` on `JsonValue.Visitor`.